**How a Claude Code review ranks the bugs it finds**

A misleading log message that harms nobody, or code that violates a `CLAUDE.md` rule, ranks lowest in a Claude Code review and is labeled Nit, a minor issue still worth fixing. A bug that was in the codebase before and that the change doesn't alter sits in the middle as Pre-existing. When the change under review introduces a bug or worsens one, it should be fixed before merging and takes the top rank, Important. These are the severities `/code-review` assigns.